Message history is not always the only state that a manual tool-use loop carries from one Claude Messages API request to the next. Picture a Go loop whose second response has a container and whose third response stops with `pause_turn`, meaning a server-side tool reached its iteration limit. The third request, the resume and all later requests must send one extra value taken from that second response: the container ID.